A street interview, a kitchen demo or a founder POV reads as a single camera point, so its cuts come from a gesture or a spoken line rather than a new angle. That is why documentary and casual UGC (user-generated content style) videos with several segments keep one framing throughout by default, such as repeating "Medium shot framing chest-up, eye-level". Camera angle and distance change between segments only if the user explicitly asks. The QuickDesign skill (anthropics/claude-plugins-community) sets this as cardinal rule #10 of its SKILL.md.